**Q: As a biostatistician, I read the anthropics/healthcare FDA protocol template as saying formal interim analyses must be specified well enough for an outside statistician to run them. Is that the standard?**

A: Yes. Section 9.4.6 of the template in the clinical-trial-protocol skill says that if formal interim analyses will be performed, you should "provide unambiguous and complete instructions so that an independent statistician could perform the analyses." Statistical stopping rules carry their own requirement. If such rules will be used to halt enrollment into all or a portion of the study, for example for safety or futility, the protocol should describe the statistical techniques and their operating characteristics.